**Recipe: pointing an MCP tunnel at your own MCP server**

The reference Docker Compose deployment of MCP tunnels on Claude Platform (research preview) has one route, `echo`, which targets a sample MCP server at `http://hello-mcp:9000`. That sample is an optional `hello-mcp` service appended to `docker-compose.yaml`. It uses the `python:3.13-slim` image and runs `pip install --quiet mcp && python hello_server.py`. When your own server is ready, you either replace the `echo` route or add routes next to it.

Suppose your server answers at `http://inventory-mcp:9000` and you want to keep the sample for testing. The proxy config in `config/mcp-proxy.yaml` becomes:

```yaml
listen_addr: ":8080"
log_level: info
tunnel_domain: abcd1234.tunnel.anthropic.com
tls:
  cert_file: /data/tls.crt
  key_file: /data/tls.key
routes:
  echo: http://hello-mcp:9000
  inventory: http://inventory-mcp:9000
```

Two rules govern the edit. First, `routes` is a flat map in which each key is a subdomain and each value is an upstream URL. Do not write it as a YAML list with leading dashes. Second, leave `tunnel_domain` in place, because the field is required. For a request to `inventory.abcd1234.tunnel.anthropic.com`, the proxy removes the `tunnel_domain` suffix, is left with `inventory`, and looks that name up in `routes`.

This recipe applies to both install paths. The manual install and the programmatic-access install, in which a `setup` service provisions the tunnel, share the listen address, log level, tunnel domain, TLS paths and routes shown above. If you installed with programmatic access, your file also has `shutdown_timeout: 30s`, the one line that the manual example lacks.